**Bringing back a past session from Claude Code's agent view**

A session deleted from the list in Claude Code's agent view can still be reached, starting with version 2.1.212. A picker shows past sessions, deleted entries among them, and whichever one the user selects comes back as a background session. To open that picker, the user types `/resume` while in the agent view.